# Design Note: Uniform Thinking-Block Binding Across Claude API Accounts

**Context.** Our Python agent runs Claude Sonnet 5.5 with adaptive extended thinking and tools, on Claude API accounts of different ages. Each thinking block the model returns is bound to its conversation prefix: the system prompt, the `tools` array and the earlier messages. Accounts created from August 31, 2026 onward enforce this by default. Accounts created before that date must opt in, which takes the `thinking-binding-controls-2026-08-01` beta header plus a value of `"error"` or `"drop_block"` for `thinking.block_binding.prefix_mismatch_behavior`.

**Decision.** Every request sets the behavior explicitly, so account age no longer changes the outcome. The call goes through the SDK's beta namespace, with `tools` and `messages` supplied by the agent loop:

```python
response = client.beta.messages.create(
    model="claude-sonnet-5-5",
    max_tokens=16000,
    thinking={
        "type": "adaptive",
        "display": "summarized",
        "block_binding": {"prefix_mismatch_behavior": "error"},
    },
    output_config={"effort": "xhigh"},
    tools=tools,
    betas=["thinking-binding-controls-2026-08-01"],
    messages=messages,
)
```

We chose `"error"` because the agent's history is append-only. A mismatch means a bug in our code, and a rejected request exposes it.

**Alternative considered: `"drop_block"`.** Under the same beta header, this value lets a mismatched request succeed. The API discards the stale thinking block and notes the discard in `input_transformations`. Claude would then proceed without that block's reasoning, and we would have to inspect `input_transformations` to learn that it had happened.

**Alternative considered: removing thinking blocks ourselves.** The API accepts a replayed assistant turn with them omitted, but Claude loses what it worked out before the tool call. We rejected this as well, and the loop replays each assistant turn whole.

**Consequence.** The agent depends on a beta header, and it keeps the system prompt and `tools` array fixed while thinking blocks are being replayed.